For the Messages API, the `claude-api` Agent Skill gives Claude SDK documentation for the project's language: installation, quick start, common patterns and error handling. It adds tool use guidance, including the beta tool runner where one is available, and streaming patterns for chat UIs. It also covers offline batch processing at 50 percent cost, current model IDs, context window sizes, pricing and common pitfalls. On prompt caching, it addresses prefix-stability design, breakpoint placement and a silent-invalidator audit.